**Q: Takeaway from Anthropic's Viaweb test on Claude 2.1?**

In that test, described in December 2023, Claude 2.1 correctly answered a question about a line native to Paul Graham's Viaweb essay wherever it appeared in the 200K context, although it had often declined to answer from planted sentences. Anthropic concluded that Claude 2.1 was much more reluctant to answer when a sentence seemed out of place in a longer context, and was then more likely to claim that it could not answer from the context given. Anthropic also noted that evaluations targeted at real-world long context retrieval tasks had not captured this particular cause of reluctance.